**Flaky network during signup. If `user_profiles.create` times out and retries, do I risk corrupting the customer's attribution?**

You risk a duplicate, which is harmless. The SDK can retry a request that times out, so a single create call can leave two user profiles (the `uprof_` records that identify an end customer on the Claude API). Store only the ID that the response returns, and send only that ID on the customer's requests. In Python:

```python
profile = client.user_profiles.create(
    access_type="passthrough",
    external_user_details={"reference_id": "cust-8f2a1c", "country": "US"},
)
print(profile.id)  # store this on the customer record
```

The other user profile can be deleted. Have your service instances read the stored ID instead of each creating a profile.